**Can one team get more effort than the organization allows?**

An Owner of a Claude Enterprise organization might want a particular team to use a higher effort level on a model than the organization's limit for that model permits. A custom role can't grant this. The limit a role sets, called its effort cap, can never be higher than the organization's effort cap for that model. The role's cap also stays in force when the role makes that model its default, so members' new conversations on the role's default model remain subject to it.